A developer at a tutoring company wants an assistant that books, moves and cancels Zoom lessons. She has connected Claude to Zoom's MCP server and is looking through its tools for one that schedules a meeting, without finding it.

The Zoom plugin, which lives in the partner-built folder of Anthropic's knowledge-work-plugins GitHub repository, explains why. Its zoom-mcp skill includes a meeting-lifecycle example, which states that the current Zoom MCP surface does **not** expose deterministic tools to create, update, list or delete meetings. The tool she is searching for is missing from that surface as it currently stands. Booking a lesson is a create operation, moving one is an update, and cancelling one is a delete, so all three of her tasks fall outside Zoom MCP. The same example sends that work to the plugin's REST API skill.